**Switching models without redoing the image budget**

An application that moves its PDF analysis from `claude-sonnet-5-6` to `claude-opus-5-6` can keep its ceiling for page-image tokens. No page's image exceeds 1,568 visual tokens on either model, or on any other Claude model. That uniform maximum exists because the Claude API sizes PDF page images to fit the Standard resolution tier's limits. Tokens for the extracted text come in addition to this amount.